**Q: What changed in the Claude Console in mid-2025 for keeping an eye on traffic and spend? I last looked around April of that year.**

Two updates followed. On May 22, 2025, the Usage page gained minute and hour level granularity, along with 429 error rates. A 429 is the API's `rate_limit_error`.

On June 23, 2025, access to the Cost page widened. Users with the Developer role could open it from that date. Previously that role allowed access to the Usage page but not the Cost page, which matches what a Developer would have seen in April 2025. After both changes, a Developer could reach the finer-grained Usage page and the Cost page.